Reviewing a colleague's deletion guard for Claude Code, Aisha asks what happens if the script can't parse what it receives. Her worry is that a parsing error would quietly let a dangerous command through.

The example `block-rm` scripts for Claude Code's `PreToolUse` hook, which runs before a tool call, refuse the call in that situation. Both the Bash and PowerShell versions print a deny decision and exit 0. In Bash:

```bash
COMMAND=$(jq -er '.tool_input.command // ""') || {
  echo '{"hookSpecificOutput": {"hookEventName": "PreToolUse", "permissionDecision": "deny", "permissionDecisionReason": "Hook could not read its input"}}'
  exit 0
}
```

The PowerShell script prints the same JSON when its parsed input is `$null`. One case differs from unreadable input: in the Bash version, a command that is simply missing turns into an empty string, and the script then makes no decision.